To get information from one project while working in another in Claude Code Projects (public beta), ask for it in the project conversation and name the project: "Check my Payments API project for how it handles retries". Claude responds by requesting access, which is a Pro, Max, and Ultra plan feature. Choosing **Always allow** opens the named project to Claude in every other project of yours, not just the one you asked from. It stays open until you switch off that project's **Let Claude access this project from elsewhere** setting, which the choice turned on.